The smallest adapter that can persist Claude Agent SDK transcripts externally needs one asynchronous way to write a list of entries under a key and one asynchronous way to read them back. In the Python SDK, those operations look like this:

```python
async def append(
    self, key: SessionKey, entries: list[SessionStoreEntry]
) -> None: ...
async def load(self, key: SessionKey) -> list[SessionStoreEntry] | None: ...
```

In the TypeScript SDK the write returns `Promise<void>` and the read returns `Promise<SessionStoreEntry[] | null>`, with `key: SessionKey` and `entries: SessionStoreEntry[]` as parameters. Together these two methods form the required part of the `SessionStore` interface.